The sandbox behind the Claude API's code execution tool has no internet access. One consequence concerns dependencies: nothing beyond the pre-installed Python libraries can be installed at runtime. Code that Claude runs in the container can use what is already there, such as pandas, matplotlib, sympy and pypdf, but a package outside the pre-installed set cannot be added while the code is running.